**`/t` and `sed` in Claude Code 1.0.115 and 1.0.117**

`/t` was added in Claude Code 1.0.115 as something users type in a prompt to disable thinking mode temporarily. Release 1.0.117 of Anthropic's agentic coding tool then added the `sed` command to the list of commands that are auto-allowed when running in acceptEdits mode.

```
/t
```